"Is the model we shipped with still supported?" asks the owner of a museum audio-guide app, after noticing that newer Claude names keep appearing. The app writes exhibit commentary through the Claude API using the model ID `claude-opus-5`.

That ID belongs to Claude Opus 5, which was released July 24, 2026. Its lifecycle status is Active (legacy). "Active" means the model is still available, so the audio guide can keep calling it. "Legacy" means it is no longer the current model in its family: that place is now held by Claude Opus 5.6.

The developer can tell the owner that Claude Opus 5 remains usable and that moving to Claude Opus 5.6 is worth considering. A migration guide for Claude Opus 5.6 describes what changes when coming from Claude Opus 5.